# Decision Guide: What Should an MCP Tool Return?

This guide follows the tool-design reference of the `build-mcp-server` skill, found in the `mcp-server-dev` plugin of the anthropics/claude-plugins-official repository. That reference names five content types that a tool on an MCP (Model Context Protocol) server can return: `text`, `image`, `audio`, `resource_link` and embedded `resource`.

**Is the result a picture?** Screenshots, charts and diagrams go in `image` content, shaped `{ type: "image", data: base64, mimeType }`.

**Is it sound?** Recordings and TTS (text-to-speech) output use `audio`, which carries the same fields under a different type: `{ type: "audio", data: base64, mimeType }`.

**Is the payload large, or might the client have no need for it?** Return a `resource_link`. This type is a pointer that the client fetches later, so the client gets to decide whether to retrieve the content. Its shape is `{ type: "resource_link", uri, name?, description? }`, and both `name` and `description` can be left out.

**Is the content small and always needed?** In that case the reference recommends an embedded `resource`, which inlines the full content.

**Is it structured data?** A text block holding `JSON.stringify(result)` works, according to the reference. The MCP spec also offers first-class typed output, in which the tool declares an `outputSchema` and returns `structuredContent`. Clients can validate output delivered this way. The reference says always to keep the text version alongside it, because not all hosts read `structuredContent` yet.

**Does none of the above apply?** Use the default type, `text`, shaped `{ type: "text", text: string }`.